**Do I need more workers, or are the ones I have dead?**

*Sessions on our self-hosted Claude Managed Agents environment are slow to start, and our Java service can read the queue stats. What do I look at?*

Two fields in the beta queue stats response separate those cases. `depth` is the number of items that no worker has claimed yet, and it is the figure to size the fleet by. `workers_polling` is the number of workers that polled in the last 30 seconds, and it serves as the liveness check.

In Java the second field is spelled `workersPolling`, and PHP uses the same spelling. C# and Go capitalize both fields as `Depth` and `WorkersPolling`. The Java call that returns them is `client.beta().environments().work().stats()`.